**Decision guide: what stays in `SKILL.md` and what moves out**

Every Agent Skill has a main file, `SKILL.md`, which Claude reads when the Skill becomes relevant. Other files in the Skill's directory are read only when needed, an approach called progressive disclosure. Three questions point to a layout.

**Do most requests need only a short recipe?** Use a high-level guide with references. Keep the YAML frontmatter and a brief quick start in `SKILL.md`, then link the long material:

```markdown
**Form filling**: See [FORMS.md](FORMS.md) for complete guide
**API reference**: See [REFERENCE.md](REFERENCE.md) for all methods
**Examples**: See [EXAMPLES.md](EXAMPLES.md) for common patterns
```

Claude opens `FORMS.md`, `REFERENCE.md` or `EXAMPLES.md` only when the task calls for it.

**Does the Skill span several subject areas?** Organize it by domain, with a separate file for each. Someone asking about sales metrics then causes Claude to read the sales schemas while the finance and marketing data stays unread. Irrelevant context stays out, token usage stays low and the context remains focused.

**Does a task have a basic form and an advanced form?** Use conditional details: write the basic case inline and link the advanced ones. A Skill for DOCX files can do it this way:

```markdown
For simple edits, modify the XML directly.

**For tracked changes**: See [REDLINING.md](REDLINING.md)
**For OOXML details**: See [OOXML.md](OOXML.md)
```

Claude reads those two files only if the user needs tracked changes or OOXML specifics.

One constraint applies whichever layout you pick. Each reference file should be linked straight from `SKILL.md`, one level deep, so that Claude reads it in full when it is needed. If `SKILL.md` points to `advanced.md` and only `advanced.md` points to `details.md`, the chain is too deep.